**Q: PIA drafted with privacy-legal's pia-generation skill. Who gets what next?**

Three handoffs follow the Privacy Impact Assessment (PIA) in this claude-for-legal skill from Anthropic.

The product team receives a conditions list with owners and deadlines. Items must be concrete: "improve security" is rejected in favor of something like "add audit logging to the admin panel's location lookup, owner: [eng lead], before launch."

The reg-gap-analysis skill comes in if the PIA uncovered an inconsistency with the privacy policy, and it tracks the policy update.

Sign-off goes to whoever approves PIAs according to the plugin's config file, `~/.claude/plugins/config/claude-for-legal/privacy-legal/CLAUDE.md`.